**My coding agent needs a "stay within the task" nudge that applies to one turn only. Must I delete the old nudges so they don't pile up?**

No, and deleting them is what breaks preserved thinking, the Claude API check that history before a replayed `thinking` block is unchanged. Append the nudge after the tool results as a turn-scoped system message, which is a `role: "system"` message with `clear_at: "next_user_message"`. Every earlier copy stays in `messages`.

Turn-scoped system messages need a beta. Without it, place the nudge as a text block after the `tool_result` blocks and leave that block where it is on later requests.

One model-specific warning applies: on Claude Sonnet 5.5, don't send either form after every tool result.